**Carrying preferences from one Claude Code session to the next**

Preferences, corrections and patterns from one Claude Code session can be kept for later sessions without anyone writing them down by hand, because Claude Code stores them on its own. The feature responsible is called auto-memory. Anyone who wants to configure the built-in memory system of Claude Code does so with the `/memory` command.